A university lab manager, Dr. Okafor, keeps a spreadsheet of research assistants who are due for a role change in the lab's Claude API Workspaces. A student is turning the sheet into a script and asks which columns it must contain so that each row points at the right person in the right place.

The script will call Update Workspace Member, a beta organization endpoint of the Claude API, which locates a membership through two path parameters. Both are strings. `workspace_id` is the ID of the Workspace, for example `wrkspc_01AbCdEfGhJkLmNpQrStUvWx`. `user_id` is the ID of the User, for example `user_01WxYzAbCdEfGhJkMnPqRsTu`. The student adds one column for each ID and inserts the values into `/v1/organizations/workspaces/{workspace_id}/members/{user_id}`. A third column holds the new role, which is sent in the request body as `workspace_role`.